A shipping supervisor works at a plant whose NetSuite account is shared with other businesses. The account has shipment records, but none of them belong to her plant. She asks how setup can say so when "present" seems misleading and "absent" would be false.

The Claude for Manufacturing plugin has a third wording. In the sample ERP scope entry in the `onboarding` skill's `erp-scope.md`, the Record types line gives every ERP record type a status. Besides "present" and "absent", it shows "present, none for this plant", meaning the type exists in the account but holds nothing for the plant:

```markdown
- **Record types:** item, assemblyitem, salesorder, purchaseorder, itemreceipt,
  inventorynumber, vendor, location - present. itemfulfillment - present, none
  for this plant. workorder - absent
```

The distinction matters because, as that file notes, an ERP account is rarely one plant's.